# Log audit: three entries from a Claude API async tool loop

The agent below runs on a model that supports async tools. A crawl job is running, and Claude uses the wait tool to pause for its result. *Holding* a wait call means leaving it unanswered for a while.

**Entry 1: "User message queued until the wait times out."** This is wrong. A user message ends the hold. Suppose the user wrote 25 seconds in and the crawl had nothing to report. The correct message answers the wait call, adds any late results (results sent after a call's first one), and places the user's text last. Because the crawl is still running, the answer's `content` is Anthropic's recommended status line, a space, and the recommended addition:

```json
{
  "type": "tool_result",
  "tool_use_id": "toolu_02",
  "content": "No news. The wait ended after 25 seconds. If a message from the user follows that you have not answered and it needs a tool call, make that call now. Otherwise write your reply in a response with no call, even if you can only say that the work is still running. Do not call wait in that response."
}
```

**Entry 2: "User message sent with the `lookup_domain` result; no reply seen."** Claude was calling a tool other than `wait`, so the recommended text had no answer to ride on. In that situation Claude's reply often doesn't reach the application. A message that isn't urgent should be kept until Claude calls only `wait` or ends its turn.

**Entry 3: "Parser error: no `text` block before `wait`."** The parser is at fault. What Claude writes ahead of a `wait` call doesn't always arrive as a `text` block, so the code must accept a response without one.